**Finding information in a downloaded Claude Desktop configuration**

After reading the Claude Desktop configuration through the Admin API, an administrator looking for the organization-wide settings finds them, in the nested v2 bootstrap format, under `config`; saved header values show up there only as a placeholder. Whether the configuration is `active` or `disabled` is recorded in `status`, and when it last changed is in `updated_at`. Policies for individual groups live in `group_settings`. The remaining two fields of the `desktop_config` response are `version` and `checksum`.